# Reference card: models, platforms and data rules for thinking titles

**Feature.** Thinking titles are streamed status lines that describe Claude's current work during reasoning. They are requested on the Messages API with `thinking.display` set to `"titles"` and the beta header `thinking-display-titles-2026-12-01`.

**Thinking modes.** Adaptive thinking and extended thinking both work. With adaptive thinking, the Python SDK argument is `thinking={"type": "adaptive", "display": "titles"}`.

**Models.** Claude 4 and later models are supported, including these:

| Model | ID |
| --- | --- |
| Claude Fable 5.2 | `claude-fable-5-2` |
| Claude Mythos 5.2 | `claude-mythos-5-2` |
| Claude Opus 5.6 | `claude-opus-5-6` |
| Claude Sonnet 5.6 | `claude-sonnet-5-6` |
| Claude Haiku 5.5 | `claude-haiku-5-5` |
| Claude Sonnet 4.6 | `claude-sonnet-4-6` |
| Claude Opus 4.5 | `claude-opus-4-5-20251101` |

**Platforms.** The status is beta on the Claude API, Amazon Bedrock, Claude Platform on AWS, Microsoft Foundry, and Claude Models on Google Cloud in both its Anthropic managed and Google managed forms.

**Amazon Bedrock exception.** On the `bedrock-runtime` endpoint, Claude 4.6 and earlier models (Claude Opus 4.6, Opus 4.5, Sonnet 4.6 and Haiku 4.5) might answer the beta header with a 400 error. In that event, send the request without the header and choose another display value.

**Data handling.** Two separate rules apply.

- *Zero data retention:* titles are eligible, with restrictions that apply to Covered Models.
- *HIPAA readiness:* titles are not eligible. For a HIPAA-enabled organization, any request carrying the titles header returns a 400 error, so the header must be omitted and `thinking.display` set to something other than `"titles"`.